**One reply format passes for client-side calls and fails for calls from code**

Tool results followed by a line of text form an acceptable `user` message when the Claude API is waiting on regular client-side tool calls. The identical layout is invalid when the waiting calls were issued by Claude's running code. In that situation, every block in the message has to be a `tool_result`, with no text at any position, the end included. This stricter format is a message restriction of programmatic tool calling, which requires code execution tool version `code_execution_20260120` or newer, and it covers only calls that came from code execution.